Anthropic's Preserved thinking page governs which edits to conversation history are valid on the Claude API. In a `/claude-api cost-optimize` pass, consulting it is required whenever the plan includes a lever that edits history, `system`, or `tools`. A client-side prune of earlier turns is one such lever: on models that run the preserved-thinking check, that edit invalidates later thinking.